**How WebView2 can delete a Claude for M365 store during a swap**

Data can be lost when an administrator on Windows copies an earlier Claude for M365 store into the in-use `Default\IndexedDB` folder while a newer-format store still sits there under its normal name. The next opening of the Claude pane can lead the WebView2 runtime to remove the newer-format store. Adding `.bak` to its name before any copying is the required step. You recognize the newer format by its shape: a single folder, with no `.leveldb` or `.blob` ending, named precisely `https_pivot.claude.ai_0`.